**`claudeAiImport.automatic3pImport`: folders and descriptions**

`claudeAiImport.automatic3pImport` was changed in Claude Desktop v5.1231.0 (2026-11-10), for third-party (3P) deployments, to keep Cowork projects' descriptions and folders, along with Cowork sessions' folders. The folders are connected again without asking the person, which lets Cowork read and change their files as it did before the move. Copies that earlier versions made don't get these items back.